A graduate student making his first pull request to the Anthropic Python SDK has written a standalone function, and he also needs a version of it that can be awaited. Both will sit next to each other in one module, so they can't share a name, and he wonders what to call the second one.

The CLAUDE.md file in anthropics/anthropic-sdk-python gives the convention: when a sync function and its async twin sit side by side, the twin is named `async_<name>`. The existing pair in `_files.py` shows the pattern:

- `to_httpx_files` is the sync function.
- `async_to_httpx_files` is its async twin.

The prefix applies to functions. Methods follow a different rule in the same guide: a method on an `Async*` class keeps the sync method's name, as `AsyncAnthropic.close()` does.